Turning rough notes into a Google Docs project brief, one that sets out testable outcomes, boundaries, owners and open decisions, is among the tasks that Automations.app lists for its Claude marketplace plugin. The plugin is called Google Docs Skills - Automations.app and contains 12 skills. The one that handles project briefs is google-docs-brief-builder.